Organizations browsing Claude Marketplace for a way to secure their software supply chain will find a listing filed under "Software supply chain security" and marked "Powered by Claude." The vendor behind it says its product was built for engineers as well as AI agents, and it calls itself "the trusted source for open source." That vendor, and the product's name, is Chainguard.